Caching a prompt from as few as 512 tokens, half of the 1024 that Claude Opus 4.8 needs, is possible on its drop-in upgrade. That model gives 1M tokens of context by default, with no larger size above it, and writes up to 128K output tokens. Its requests count against their own rate-limit bucket instead of the combined Opus 4.x pool, and fast mode exists for it on the Claude API and no other platform. These figures belong to Claude Opus 5.